The `study-plan` skill belongs to the Law Student plugin in Anthropic's GitHub repository anthropics/claude-for-legal. It builds or updates a long-term study plan for bar prep or exam prep. The plan is divided into phases, weights subjects by the student's weakness in them, and includes a daily session schedule that adapts to the session history kept in `study-plan.yaml`. A student invokes it with this command:

```
/law-student:study-plan
```

Its description names the requests it is meant for: "build a study plan", "plan my bar prep", "schedule my studying" and "how should I study for [X]".